Handling protected health information (PHI) with Claude on Google Cloud raises the question of which variant offers Anthropic's arrangement for it. The Google managed variant follows the cloud provider's own compliance policies. The variant in which Anthropic is the data processor, Claude Models on Google Cloud (Anthropic managed), offers HIPAA readiness, with a set of requirements written specifically for that platform that a team should review.